Farid runs a small agency and wants one model writing code for client repositories and a different one handling the back-and-forth with him about what to do next. He also wants to choose how much effort new coding tasks get, without repeating it each time.

A Claude Code project separates these choices. In Projects, which is in public beta on Pro, Max, Ultra, Team, and Enterprise plans, Claude coordinates from a single project conversation and starts a thread for each task. Both settings are in **Project settings > General**:

- **Threads** sets the model and the effort level for new threads.
- **Coordinator** sets the model for Claude in the project conversation.

The **Threads** setting applies to new threads. For a thread that is already running, Farid changes the model with that thread's own model picker.